Track failures per organization if you read local session transcripts through the Compliance API and some organizations use customer-managed encryption keys. One response cannot reveal a key problem, since the 503 reads "Captured content is temporarily unavailable. Try again shortly." whether the cause is transient or an unusable key. Only a pattern does: the same error recurring for one organization. Local sessions are those run on users' machines, and an unusable key on their transcripts is never reported as `not_captured`.